# Worked example: setting up Claude Code on a new laptop

Priya has a new laptop and a repository hosted on github.com. She opens Claude Code in the repository and works through these commands.

```
/login
/init
/install-github-app
/install-slack-app
/mobile
/ide
/keybindings
```

`/login` signs her in to her Anthropic account. Its counterpart, `/logout`, signs her out.

Next, `/init` gives the project a `CLAUDE.md` guide. Had she set `CLAUDE_CODE_NEW_INIT=1`, she would have gone through an interactive flow that also walks through skills, hooks, and personal memory files. The command finds her OpenAI Codex configuration and offers to carry it over with `/import`; it makes the same offer for Google Gemini CLI configuration.

With `/install-github-app`, she selects the repo and configures the integration for the Claude GitHub App. An optional step sets up GitHub Actions workflows and secrets. This works because her repository is on github.com. A colleague whose git remote is on gitlab.com or bitbucket.org would see a notice, and the command would exit without starting setup. For GitLab pipelines, that colleague would use GitLab CI/CD.

`/install-slack-app` opens a browser, where she completes the OAuth flow for the Claude Slack app. `/mobile` then displays a QR code for downloading the Claude mobile app; `/ios` and `/android` do the same.

She finishes with her editing environment. `/ide` manages IDE integrations and shows their status, and `/keybindings` opens her keyboard shortcuts file. She notes `/hooks` for viewing hook configurations and `/help` for help and the available commands.